**Q: In the initiating-coverage skill's DCF sensitivity matrix, WACC runs down the rows and terminal growth across the columns, yes?**

Yes. Task 4 (Chart Generation) of the initiating-coverage skill, in the equity-research plugin of the anthropics/financial-services repository, stores discounted cash flow (DCF) sensitivity data from the Task 3 valuation as a NumPy array of price per share. Each row is a WACC (weighted average cost of capital) value and each column a terminal growth rate. The skill's illustrative sample has six rows and five columns, with `np` as NumPy:

```python
wacc_values = [7.0, 8.0, 9.0, 10.0, 11.0, 12.0]
terminal_growth = [1.5, 2.0, 2.5, 3.0, 3.5]

dcf_sensitivity = np.array([
    [66, 71, 76, 82, 89],
    [58, 62, 67, 72, 78],
    [52, 55, 59, 63, 68],
    [47, 50, 53, 56, 60],
    [42, 45, 48, 51, 54],
    [39, 41, 44, 46, 49]
])
```